**Moving from the terminal to the desktop app fails**

Sofia, a designer who codes on a Mac, tries to go from her terminal session in Claude Code to the Claude Desktop app with `/desktop` (alias `/app`). The app doesn't open, and she sees:

```text
Error: Couldn't open Claude Desktop (`open` exited 1: LSOpenURLsWithRole() failed for the URL claude://resume?session=<session-id> with error -10814). Open Claude Desktop and try again.
```

The system command that Claude Code uses to open Claude Desktop failed, and the parentheses show which command it was. After `/desktop`, her session stays in the terminal.

The same failure can follow `claude --desktop` in the shell. That form prints the message without the `Error:` prefix and exits with status 1. In either case, Sofia opens Claude Desktop herself and runs the command again.